**Q: A whole container per session seems heavy. Couldn't I run two sessions of the docker-memory quickstart on one filesystem without trouble?**

No, their memories would collide. In the claude-quickstarts docker-memory demo, a memory store mounts at a fixed path derived from its name, such as `/mnt/memory/user-preferences`, and the agent addresses that exact path. Two sessions sharing a filesystem would read and overwrite each other's directory. One container per session is what keeps memories apart. A fresh container gives each session its own mount, and that mount is clean even after a crash.